**Q: How long can the main file of my Claude skill get, and where should all my detailed documentation go?**

Keep SKILL.md, the skill's main file, under 5,000 words. That is the recommendation in Anthropic's "The Complete Guide to Building Skills for Claude", given as a solution for large context issues, where a skill seems slow or responses are degraded.

Detailed docs should move to `references/`, and SKILL.md should link to those references instead of including their text inline. These steps address two causes that the guide identifies: skill content that is too large, and all content being loaded instead of using progressive disclosure.